DevExpress Office & PDF File API is a plugin listed in the Claude marketplace. It provides DevExpress Office File API skills for headless .NET document automation. Among the individual skills named in its listing are `devexpress-office-file-api-pdf`, `devexpress-office-file-api-barcode`, `devexpress-office-file-api-excel-export` and `devexpress-office-file-api-presentation`, each aimed at building .NET applications with a particular DevExpress API or library.